Alan Cowen, founder of Hume AI, made a forecast about voice AI in Anthropic's Hume AI case study: "In a few years, voice AI will be omnipresent, serving as the primary interface for human-AI interactions." He predicted that voice AIs will have human-level emotional intelligence and indistinguishable voices, will speak all languages, and will be embedded in almost every software product, smartphone, and wearable.